# How an OAuth access token reaches an MCP server from the Claude app

OAuth is a standard that lets each person sign in with their own account. When an MCP server uses it, three parties cooperate: the server, Claude, and the identity provider, which is the service that manages the users' accounts.

The identity provider has to work with Claude, and developers should check it against the requirements in Claude's authentication guide before building. Client ID Metadata Documents (CIMD) are the recommended way for a provider to recognize apps like Claude. Dynamic Client Registration is older and continues to work with Claude, though it is deprecated in the MCP specification.

For a company server, the connection begins in the Claude app's organization settings, where the company enters the server's URL under Connectors. A member then locates the server in their personal list of connectors and clicks Connect, which opens the company's usual sign-in page. After that sign-in, Claude receives an access token, a temporary secret that identifies that one person. Claude sends the token with every request and can act in the person's name, for example by booking a meeting room.

Sign-in can also start in the middle of a chat. With lazy authentication, an OAuth-only setup labeled **Sign in when needed** in the Claude app, safe tools run without sign-in. When Claude calls a tool that does need it and has no access token, the server answers with a `401` error. A Connect button appears in the chat, the user signs in, and Claude repeats the tool call with a token attached.